**Q: Enterprise admin here. What controls do I get with Claude Science, and is there anything to do before rollout?**

On the Enterprise plan, Claude Science is available with SSO (single sign-on), SCIM provisioning, custom roles, usage analytics and the Compliance API. You also get control over features such as connectors, skills, remote compute and package mirrors, among others. Before rollout, note that Claude Science is currently in beta, and for that reason Anthropic advises admins to review the documentation first. The documentation covers getting started, connecting tools and compute, and admin setup for Team and Enterprise.